Thirty days, on a rolling basis, is the least amount of activity history that Anthropic recommends keeping for Claude on Amazon Bedrock. That history helps you see how Claude is being used and look into possible misuse. Recording it gives AWS and Anthropic no access to your content. The Bedrock feature that can capture the prompts and completions is the invocation logging service.